**A bug report says the agent rarely explains its next step**

A tester reports that a support-ticket agent on Claude Opus 5.6 shows only an occasional note before its tool calls, even though the request sets `display: "updates"` and sends the `thinking-display-updates-2026-08-18` beta. The developer should ask whether the request uses a higher effort level and whether the run involves a long chain of tool calls. Either one makes the model write fewer notes. The feature affected is progress updates, the short `thinking`-block notes that Claude Platform offers in beta.